A script that maps "the second value" of Claude's JSON to a spreadsheet column can put data in the wrong place, because the order of values in Claude API structured outputs (responses constrained by a JSON schema) can vary. Lookups by key avoid that problem. Two more habits make the read safe: take the JSON from the final `text` block in the response's `content`, and do so only after confirming that generation finished normally, which the response signals with `stop_reason: "end_turn"`.